**What roles can I assign when I update a service account's workspace membership? Exact strings, please.**

The `workspace_role` body parameter on the Claude API's Update Service Account Workspace Member endpoint takes one of four strings:

- `"workspace_admin"`
- `"workspace_developer"`
- `"workspace_restricted_developer"`
- `"workspace_user"`

These four make up the type `NoBillingWorkspaceRole`. Pick one and put it in the JSON body of `POST /v1/organizations/workspaces/{workspace_id}/service_accounts/{service_account_id}`; it replaces the role the service account currently has in that workspace. The request needs an OAuth access token with the `org:admin` scope and cannot be made with an Admin API key.